**List calls hang for a minute, then 529, on our self-hosted Managed Agents server**

*Happens when traffic is heavy. How should my client handle it?*

List requests can time out when a self-hosted Claude Managed Agents server is under load. The server holds the request for up to 60 seconds and then returns a `529` error, which matches what you're seeing.

Read the `retry-after-ms` header on the error response, wait for the time that it gives, and retry the request after that.

You can also lower the load that leads to these timeouts. Request smaller pages from list endpoints, or send fewer requests at once, for example by limiting how many list calls your client runs in parallel.